# Comparison: AI Steering Committee and AI Implementation Champions

Anthropic's Enterprise AI Transformation Guide for Life Sciences argues that technology alone cannot drive AI adoption in science, because people and scientific workflows have to evolve alongside it. Organizations that leave change management as an afterthought struggle with adoption, especially when scientists see AI as adding work rather than removing it. Two groups that the guide recommends for this change are compared below.

| | Steering committee | Implementation champions |
|---|---|---|
| Position | A body representing critical functions | Individuals at every level, beyond the committee |
| Members | A C-suite sponsor, functional leaders, technology executives, finance representatives, and legal or compliance leaders | Respected managers, technical experts, early adopters, and thoughtful skeptics |
| Contributions | Clearing organizational obstacles, understanding operational realities, grasping implementation requirements, tracking ROI and budgets, setting governance | Influencing peers, understanding both legacy systems and AI, bringing energy, asking questions that surface real risks |
| What the group needs | Real decision-making authority | Extra training, direct access to leadership, and recognition that makes their advocacy visible |

The presence of skeptics among the champions fits the way the guide treats doubt in general. It regards the skepticism of scientists, bioinformaticians and regulatory specialists as legitimate, since they have seen plenty of tools that promised to make their lives easier and added burden instead. According to Anthropic, scientists respect leaders who flag the hard parts early instead of overpromising.